A solo developer is building a recipe assistant for iPhone and wants it to talk to Claude. Her first draft hides a secret key inside the app bundle, which anyone could extract. Her second draft adds a small relay server that she has to host and keep running.

App Attest on Claude Platform removes both workarounds. It is an authentication method for iOS and macOS apps that call the Claude API directly from the device. Every installation relies on Apple's App Attest service to prove that it is a genuine, unmodified build of the app she registered. Anthropic then gives that device a short-lived access token, and the usage is billed to her workspace. Her app ships without an API key, and she has no proxy to operate. She adopts it through the Claude for Foundation Models Swift package, which is in beta.